Suppose a response lists five security controls: two rated `passed`, one `failed`, one `descriptive`, and one rated `not_attested` with `status` `attestation_not_enabled`. Counted the way the Security posture page's summary line counts, two controls passed out of a total of three. The `descriptive` entry is ignored, and so is the `attestation_not_enabled` one, although other `not_attested` entries would join the total. This arithmetic is the caller's job, because the Compliance API's Security posture endpoint (`GET /v1/compliance/organizations/{organization_id}/security_posture`) supplies only the `controls` entries, without a score or any overall or group count.